Is anything degraded at the moment? What will most likely page the incoming oncall next? Which single open item must they not drop? A handoff report has to answer those three questions in just two short sentences, written without jokes and clear enough for someone who has no context. Anthropic's claude-tag-oncall plugin assigns that job to the TL;DR section of the report template used by its `oncall-handoff` skill.